**What is La Growth Machine, and why does it show up in the Claude marketplace?**

La Growth Machine, often shortened to LGM, describes itself as a multichannel sales outreach platform. It appears in the Claude marketplace because it offers an extension that connects an LGM account to Claude. The listing's own summary names four things you can manage "directly from AI" once the two are connected: campaigns, leads, audiences and conversations. In practice, someone who already runs outreach through La Growth Machine can add the extension and work with that outreach by talking to Claude.